`next_page` doubles as the stop signal on the local and remote session endpoints of Anthropic's Compliance API. Those endpoints omit `has_more`, so a client keeps paging until `next_page` comes back as `null`. They are the exception. On the other paginated endpoints, both the cursor scheme and the page-token scheme include `has_more` in the response to indicate when to stop.